**Runbook: what each message from the Managed Agents tool loop means**

These entries cover the output of Anthropic's reference custom tool loop for Claude Managed Agents (beta), an asyncio client for Python 3.11 or later and `anthropic` 2.19.0 or later.

**`Send failed, retrying in 10 seconds`**
A call to `sessions.events.send` ended in 408, 409, 429 or a 5xx status. An `APIError` with no status lands here too, because the status is read as `getattr(error, "status_code", None) or 500`. The loop's `send` helper repeats every 10 seconds with no attempt limit. This sits on top of the SDK's own retries, set by `AsyncAnthropic(max_retries=10)`. The helper needs no intervention to try again.

**`Send refused, so dropping it`**
The status was below 500 and was not 401, 403, 408, 409 or 429. Repeating the request would get the same answer, so the event is discarded and the loop carries on. An archived session is one cause.

**An `APIError` with status 401 or 403 raised from a send**
These two are fatal. The helper re-raises them without retrying.

**`Stream failed, reconnecting`**
The connection attempt or stream hit 408, 409, 429, a 5xx, an error without a status, or status 200, which is how an error event inside the stream appears. The loop waits 1 second and connects again. Any other 4xx is raised. A stream that simply ends before the turn is done also reconnects after 1 second, without printing this line.

**`RuntimeError: Not running <call id>: its permission is <state>`**
A custom tool call had a state the loop does not recognize. Until a confirmation or result is recorded, the state is the tool-use event's `evaluated_permission`. Anything outside `ask`, `allow`, `deny` and `"closed"` makes the loop refuse to execute the tool.

**A prompt vanishes at exit**
On finishing, the loop cancels every task left in its `asyncio.TaskGroup`.